# Prompt review: a call-logging request for Claude in Chrome

A sales rep drafted this prompt for Claude in Chrome, with Google Calendar and Salesforce logged in:

```text
Log my calls from today in Salesforce.
```

The reviewer proposed a fuller version:

```text
Log my calls from today in Salesforce.

Steps:

  1. Go to my Google Calendar and find today's external meetings (skip internal)
  2. For each meeting, look up the attendees in Salesforce
  3. Create an activity log for each call—I'll provide a quick summary of what was discussed
  4. Format each log with next steps included

Do not submit. Show me everything for review before saving to Salesforce.
```

**Scope.** The first step says where the meetings come from and excludes internal ones, which the short draft left unstated.

**Division of work.** Step 3 tells Claude that summaries are coming. Claude first lists the external meetings with their Salesforce match and a status such as "Ready to log" or "Needs input". It then turns each summary into a draft with Subject, Type, Related To and a Description that holds discussion points and next steps.

**Review.** Claude in Chrome already asks for approval before clicking "send," "publish," "post," "submit" or similar buttons, whether it's sending an email, posting to social media, submitting a form or messaging someone for the user. The closing line adds an explicit request to see everything before it's saved to Salesforce.

**Reuse.** Once the log format works, the rep can keep the prompt as a shortcut, which is a saved prompt, by clicking the shortcut icon below the successful prompt. The rep can then set a schedule for the workflow's next run, or start it by hand by typing "/" and selecting the shortcut.